# How to Work Through the Parameter Fixation Strategy Skill

The Parameter Fixation Strategy skill is Skill 4 of scientific-problem-selection, part of the bio-research plugin in Anthropic's knowledge-work-plugins repository on GitHub. It helps a scientist choose which project parameters (system, question, tool, application and others) to fix and which to let float.

**1. Bring four inputs.** To start Phase 1, the skill asks for your current project description, a list of what you think is fixed versus floating, your lab's core expertise, and the aspect that excites you most.

**2. Pick one constraint.** Apply the One Parameter Rule: fix one meaningful constraint and let the others float. The skill's reasoning is that constraints engender creativity, since limitations focus resourcefulness. Choose the parameter in which you hold an advantage, and respect technique-application match, which means not forcing tools into the wrong problems.

**3. Sketch a Project Ensemble.** This is a group of possible projects built on the same core fixed parameter, X, with the other parameters varied. The template reads:

```
Core Fixed: [X]

Possible Projects:
1. [X] + [A] + [B1] → [Outcome]
2. [X] + [A] + [B2] → [Outcome]
3. [X] + [C] + [B1] → [Outcome]

All share [X], but float other parameters
```

Projects 1 and 2 differ only in B1 versus B2, while projects 1 and 3 differ only in A versus C, and each line ends in its own outcome.

**4. Collect the deliverable.** The work ends in a 2-page Parameter Strategy Document. Its first page covers current state and analysis, including a diagnostic summary and Goldilocks test results. Its second page covers strategy and contingencies, and the Project Ensemble belongs there.